In a postmortem for a drone-photography captioning service, one question stands out: the cloud service holding the company's encryption key timed out for a long stretch, so why did Anthropic send no alert?

Organization webhooks on the Claude API (beta, header `webhooks-2026-10-07`) report refusals of a customer-managed encryption key. An outage or timeout at the key management service (KMS) isn't a refusal, so both `external_key.failed` and `external_key.recovered` might be missed.

A second gap belongs in the same write-up. When keys at several organizations start failing at about the same time, the cause might be Anthropic or a cloud provider. Both events might then be missed, along with the emails that usually go to members who can manage encryption keys.

The action item is to alert on the three `cmek_key` Messages API errors, including `cmek_key_unreachable`, which means Anthropic can't reach the KMS.